A network drop broke one request in Chen's billing assistant. His retry left out the extra values that he had supplied on the original call, because he expected the conversation object to remember them.

He is working with a message thread, the beta feature in the Anthropic Python SDK that keeps a conversation on the server (`client.beta.messages.thread(...)`). Per-call values are the arguments given to a single call such as `send()` or `stream()`, as opposed to those set on the thread. They must be passed again in these cases:

- after any failed call
- after a stream that ended early
- when a resumption token is passed
- when `resumption` is disabled

Chen's case is the first one, so his retry code has to supply the values again. Where a tool runner or a manual resume is involved, credentials and MCP servers belong on the thread or runner instead.